**Personal, project, and organization features in Claude Code**

Claude Code extensions such as skills, hooks, and CLAUDE.md files can exist at three levels. Personal features apply only to you. Project features are shared with your team through the repository. Organization features come from your administrators. The same feature can appear in two places, such as a personal `deploy` skill and a project `deploy` skill, and what Claude Code then uses depends on the type of feature.